Hannah, a paralegal, has finished a Claude skill for formatting meeting summaries. It worked the one time she tried it, and she wonders whether that is enough to upload it.

Anthropic's Complete Guide to Building Skills for Claude lists six checks under "Before upload". Three concern triggering, meaning whether the skill comes into use for a given request. She should test that it triggers on obvious tasks, test that it triggers on paraphrased requests, and verify that it doesn't trigger on unrelated topics. Next, functional tests must pass, and tool integration must work if the skill uses tools. Finally, the skill is compressed as a .zip file.

Her single trial covered only the obvious case. She tries rewording it as "tidy up my notes from this morning's call", asks an unrelated question about travel, runs her functional tests, and then creates the .zip file.